A retired bookkeeper looks after his wife's iPhone and is wary of letting an assistant near it. What if a loosely worded request wiped the phone? The listing for the Tinyphone plugin in the Claude marketplace speaks to that worry. Tinyphone keeps only chosen apps on a kid's or a parent's iPhone, and Claude can change a phone through it on request. According to the listing, Claude asks the user first before it does any of these: deletes, erases, restarts or updates a phone, removes a passcode, turns on Lost Mode, or invites someone. So if he told Claude to erase the phone or take off its passcode, the listing says Claude would ask him before carrying out the action.